**Got `workflow_run_open` archiving a single thread in Managed Agents. The run isn't even active, it's idle. What should I retry with?**

There is nothing to retry. In Claude Managed Agents (beta), a workflow run is the background execution of a program the agent wrote, and the server creates session threads for its agents as needed. Archiving one of those threads returns 400 with `error.details.error_code: "workflow_run_open"` for as long as the run is open, and an idle run counts as open just like a running one. The exception is a thread that the server has already archived. You don't need to manage these threads, because the server archives a run's threads itself. Drop the archive call for them from your client.